**`IZoomVideoSDKShareAction` and screen share subscription on Windows**

`IZoomVideoSDKShareAction` is the object that the Zoom Video SDK for Windows passes to the `onUserShareStatusChanged` callback, and screen share subscription must go through it. The Zoom plugin's `video-sdk/windows` skill marks this as critical and as different from video subscription. It warns that subscribing through `user->GetShareCanvas()` does not work for remote screen shares.

```cpp
// WRONG - This won't work for remote screen shares!
user->GetShareCanvas()->subscribeWithView(hwnd, ...);

// CORRECT - inside onUserShareStatusChanged
IZoomVideoSDKCanvas* shareCanvas = pShareAction->getShareCanvas();
```

In the correct form, `pShareAction` is the callback's `IZoomVideoSDKShareAction*` parameter.